**`terraform plan` stopped with an error on my Anthropic service account and federation rule. Did somebody delete them?**

The error doesn't tell you that. A login or federation profile without the `org:admin` scope can't see service account or federation resources on the Claude API. When a plan, apply or destroy with the Anthropic Terraform provider (`anthropics/anthropic`, in beta) reaches one under such a credential, it stops with an error and keeps the resources in Terraform state.

Types such as `anthropic_service_account`, `anthropic_federation_issuer` and `anthropic_federation_rule` may therefore still exist, hidden from the credential in use. To learn their real status, give the provider block that manages them a credential with `org:admin` and plan again.